**I keep seeing `compact-2026-01-12` and `compact_20260112` in Claude code samples. Is one of them a typo?**

Neither is. They are two separate identifiers for threshold compaction, the beta feature that has the Claude API summarize older context at a token threshold. The hyphenated `compact-2026-01-12` is the required beta header. The underscored `compact_20260112`, with no separators in the date, is the edit type that goes in `context_management.edits`. A Messages API request uses both, as in this Python SDK call:

```python
response = client.beta.messages.create(
    betas=["compact-2026-01-12"],
    model="claude-opus-5-6",
    max_tokens=16000,
    messages=messages,
    context_management={"edits": [{"type": "compact_20260112"}]},
)
```

In Python, the header value is passed through the `betas` list.